`issuer`, in the `inferenceIdpOidc` object of Claude Desktop on third-party (3P) (since version 2.7032.0), is an HTTPS issuer that supports OpenID Connect discovery. Enter your identity provider's discovery URL without `/.well-known/openid-configuration`. If the `issuer` value inside the discovery document ends with a slash, end your value with a slash too. The alternative is to leave `issuer` unset and supply both `authorizationUrl`, the HTTPS authorization endpoint, and `tokenUrl`, the HTTPS token endpoint.